**Q: Every breakout room in my Zoom App stores its own state on my server. How do I pull it all together for the whole meeting?**

Query by the parent meeting and merge the results. The cross-room sync example in the Zoom plugin, a partner-built Claude plugin in `anthropics/knowledge-work-plugins`, uses a backend GET endpoint keyed on `parentUUID`, the original meeting's UUID that links all breakout rooms to the main meeting:

```javascript
app.get('/api/meeting/:parentUUID/state', async (req, res) => {
  const rooms = await db.find({ parentUUID: req.params.parentUUID });
  const aggregated = rooms.reduce((acc, room) => {
    // Merge state from all rooms
    return { ...acc, ...room.state };
  }, {});
  res.json(aggregated);
});
```

The endpoint finds every room with that `parentUUID`. It then uses `reduce` and object spread to merge each room's `state` object into one, which it returns as JSON.